A person outside the organization can't be given an external or public link, and access can't be limited to a chosen list of coworkers. Any member of the organization who holds the link is able to open the item. These are the sharing rules for live artifacts, the artifacts created in Claude Cowork before August 19, 2026.